A hobbyist building a newsletter digest wants to try the tests that come with Anthropic's claude-cookbooks summarization guide. She has two worries: whether her account can handle the volume of requests, and whether failing tests would mean she broke something.

The README for this evaluation, which runs on the Promptfoo tool, addresses both. It warns that running the full eval suite may require higher than normal rate limits, and it suggests considering running only a subset of the tests in Promptfoo. On failures, it says: "Not every test will pass out of the box - we've designed the evaluation to be moderately challenging." Some failing tests on an unmodified run are therefore expected, because the authors set the difficulty that way on purpose.